**The eight transient validation report codes**

Transient report codes mark temporary conditions in marketplace validation (`validate_repository` and `validate_archive` in the Claude Enterprise Plugins API). After one of them, the identical request might succeed later:

- `marketplace_repo_access_denied`
- `marketplace_validate_network_error`
- `marketplace_sync_transient_fetch_budget_exhausted`
- `marketplace_host_unreachable`
- `marketplace_host_timeout`
- `marketplace_host_server_error`
- `marketplace_host_rate_limited`
- `marketplace_validate_deadline_exceeded`

The last code, reported when a validation does not complete within 120 seconds, is usually transient but not always. All of them arrive inside the report, not as an HTTP error status.